**Q: Prerequisites for turning a Claude Desktop managed MCP server into a marketplace plugin so it runs on the SSH host?**

There are three requirements for moving a server out of `managedMcpServers` and into a plugin from your organization's plugin marketplace:

1. The SSH host has SFTP. Claude Desktop needs it to copy the plugin to the host.
2. The server's command works on both the host and the device, because local Code sessions start the server on the device.
3. `isLocalDevMcpEnabled` is `true` and `allowedPluginMcpServers` is unset. With other values, the session can refuse a plugin's local servers.

The move is meant for a server that only Code sessions use and that has to work on the host's files.